`max_tokens` is a per-request limit in the Claude Messages API, so it doesn't bound a whole loop of tool calls. With interleaved thinking, where Claude can reason again after each tool result, a setting such as `max_tokens=16000` applies to each request in the loop separately. For a figure that covers the turn, a developer uses a task budget, which gives Claude a target for that turn.